Checking a stored signing key calls for a reference that the log's serving path has no way to change. For the beta transparency log of Access Transparency events, Anthropic supplies one by listing the fingerprint of each checkpoint-signing key in its documentation, apart from the API. (A checkpoint is the log's signed commitment to all entries so far.) Whether your copy of a key was saved from a past Compliance API `GET /keys` call or is pinned inside your tooling, the place to confirm it is the "Published key fingerprints" table.